`betas` is how `client.beta.skills` accepts beta names in Claude SDK releases that no longer send the `skills-2025-10-02` header, such as Python SDK 1.2.0 and later. It serves Agent Skills features that are in beta; the Skills API itself is out of beta and needs no beta header. C# and Go call it `Betas`, Java uses `.addBeta()`, and Rust uses `.add_beta()`.